Forty minutes into a Spanish tutoring session, a learner asks for a printable verb worksheet. The app's worksheet tool is deferred, and the developer assumes that bringing it in this late will throw away the cached prompt. Her draft fix is to load everything at the start.

She can keep the tool deferred. In the Claude API, `defer_loading: true` holds a definition out of the initial system prompt until tool search returns a `tool_reference` for it. That mid-conversation load doesn't invalidate an existing prompt cache entry.

Breakpoint placement is what needs attention. When a request mixes both kinds of tools, `cache_control` belongs on a non-deferred one, such as the vocabulary lookup that is always loaded:

```json
"cache_control": { "type": "ephemeral" }
```

The worksheet tool can't hold the breakpoint, because `defer_loading: true` and `cache_control` can't share a tool.